**Keeping a replaced server key dead after a Compose restore**

A server API key that you replaced becomes valid again after a self-hosted Claude Managed Agents restore on Docker Compose, unless the `.env` of the release being started holds the new one. Set it before starting anything:

```
CMA_SERVER__API_KEY=<new key>
```

The terminal matters as well. It must not have `ANTHROPIC_API_KEY`, `ANTHROPIC_AUTH_TOKEN`, or `ANTHROPIC_BASE_URL` set, because Compose forwards them to the server service, and it needs `COMPOSE_FILE` exported when the stack uses that variable. From there, bring up just the `cma-server` service, adding the `lb` load balancer for stacks on `docker-compose.scale.yml`.